A manufacturer is scheduling exports of employees' Claude Code and Cowork transcripts and needs to know how long the data stays retrievable. An admin mentions having set a short period for projects, so the developer assumes everything expires on that timer.

The project setting is irrelevant here. For local sessions in the Compliance API, meaning Claude Enterprise conversations on users' machines, captured content is kept 6 years from capture by default. The organization that ran the session can override this with a finite custom conversation retention period, either shorter or longer. It is set in claude.ai on the Data and privacy page under **Organization settings**. Only a period for chats or for all data counts; periods for projects or artifacts leave local sessions untouched.

The developer should check those two settings before planning the schedule. Organizations with HIPAA readiness enabled follow a different rule: 30 days, or the custom period if shorter.